**Could someone spell out what the thread helper in Anthropic's SDK takes care of, and what's left to me?**

The helper builds every request for a message thread, the Messages API beta that keeps a conversation on the server for a short time. On the first turn it creates the thread, and on later turns it continues it. It attaches the `message-threads-2026-08-12` beta header, and it replays the whole conversation when the thread can't be continued. In Python you get one from `client.beta.messages.thread(...)`. Persistence is your job. The helper holds the full conversation in memory only as long as the helper object exists and writes it nowhere else, so a conversation that has to outlive your process needs a copy that you keep.